A university sysadmin has two identifier-like values for the same Slack workspace in his notes and cannot tell which belongs in the URL when he changes Claude's settings there.

The prefix settles it. In the Claude API's beta Update Slack Workspace endpoint, which edits a workspace's Claude Tag settings, the `id` path parameter is the workspace's identifier: a string that starts with `slws_`. It fills the last segment of the path:

```
POST /v1/organizations/claude_tag/slack_workspaces/{id}
```

He picks the value beginning with `slws_` and stores it in a shell variable such as `$ID`. A quick check in his script that the string has this prefix catches a pasted wrong value early. The response also carries a separate `workspace_id` field nested under `slack`, alongside the top-level `id`.